**I assumed the timestamps on roles from `anthropic_rbac_roles` are Unix epoch numbers. Is that what I'll get?**

No, both are strings. The `anthropic_rbac_roles` data source in the Anthropic Terraform provider gives every RBAC Role in its `items` list two time attributes, and each one is an RFC 3339 datetime string. The `created_at` attribute indicates when the role was created, while `updated_at` indicates when the role was last updated. Both are read-only, so your configuration can reference them but cannot set them. This example collects the last update time of each role, keyed by role ID:

```hcl
data "anthropic_rbac_roles" "all" {}

output "last_updated" {
  value = { for r in data.anthropic_rbac_roles.all.items : r.id => r.updated_at }
}
```